Amazon Bedrock and Claude Models on Google Cloud (Google managed) are platforms where the cloud provider, not Anthropic, is the data processor for Claude. For controls equivalent to Anthropic's zero data retention (ZDR) and HIPAA readiness arrangements, a developer on either platform should consult that platform's own data retention and compliance policies. Claude Platform on AWS and Claude Models on Google Cloud (Anthropic managed) are different, since Anthropic processes the data there.